**Cleaning the screen after a stream `error` event**

A chat interface streams the continuation of a Claude turn, shows two new sentences, and then receives an `error` event. Those two sentences should come off the display. The request is resent with its original resumption token, and the API generates new output when it serves that resend, which is also billed and may rerun server tools. Clearing a failed stream's new output is part of retry handling in Resumable Messages, currently a Claude Platform beta.